**Comparison: how the Messages API and Managed Agents report a streaming refusal**

Two Claude Platform products signal a streaming refusal (a response that a safety classifier stopped while it streamed), and each puts the signal in a different place.

| | Messages API | Managed Agents |
| --- | --- | --- |
| Event to inspect | `message_delta` | `session.status_idle` |
| Test | `stop_reason` is `"refusal"` | `stop_details.type` or `stop_reason.type` is `"refusal"` |
| What happens | `message_stop` ends the stream | The turn ends and the session goes idle |
| Status | Available | Beta |

In the Messages API, one test is enough. The `message_delta` event holds the stop reason, together with `stop_details`, which contains `category` and `explanation`.

Managed Agents needs two tests, and a match on either means that the turn was refused. On a refused turn, `stop_reason.type` can be `"end_turn"`, so that field alone can miss a refusal. `stop_details` can be `null` on a refused turn, so it can miss one too. On any turn that was not refused, `stop_details` is `null`.

Platform coverage also differs. Streaming refusals are stable on the Claude API, Amazon Bedrock, Amazon Bedrock (bedrock-runtime), Claude Platform on AWS, Claude Models on Google Cloud (Anthropic managed and Google managed) and Microsoft Foundry, and the Messages API reports them on all of these. For Managed Agents they are in beta on the Claude API and Claude Platform on AWS.

Following a Managed Agents session's events is one of four cases in which these signals matter. The other three are showing users text as it arrives, acting on partial output such as a tool call before the response is over, and keeping a conversation going after an early stop.